# Scope Reference for Zoom MCP Tools

Tools used through the Zoom plugin for Claude (a partner-built plugin in anthropics/knowledge-work-plugins) each depend on a scope, meaning a named permission contained in the access token. The plugin's Zoom MCP troubleshooting guide pairs six tools with the scope that each one needs.

| Tool | Scope |
|---|---|
| `search_meetings` | `meeting:read:search` |
| `get_meeting_assets` | `meeting:read:assets` |
| `recordings_list` | `cloud_recording:read:list_user_recordings` |
| `get_recording_resource` | `cloud_recording:read:content` |
| `create_file_with_content` | `docs:write:import` |
| `get_file_content` | `docs:read:export` |

The tools fall into three pairs by scope prefix: two use `meeting:` scopes, two use `cloud_recording:` scopes, and two use `docs:` scopes. No scope in the table is shared, so the scope for searching meetings differs from the scope for fetching their assets, and the scope for listing recordings differs from the scope for retrieving a recording resource.

A missing scope can show up as an authentication error. `Invalid access token` (`-32001`) is returned when the token lacks the exact MCP scopes for the called tool, and also when the token has expired or been revoked. For this error the guide prescribes refreshing the token, updating `ZOOM_MCP_ACCESS_TOKEN`, restarting Claude Code, and verifying the MCP-specific granular scopes.

Meeting assets retrieval can fail even with a valid token. The absence of `meeting:read:assets` is one of the three most frequent explanations. The other two are a guessed `meetingId` passed in place of the right UUID or numeric ID, and a user who has no access to that meeting's assets.